Check for understanding is a teaching skill in Anthropic's Claude for Teachers, announced on August 28, 2026 and co-developed with Learning Commons. It builds short, standards-aligned checks for understanding that surface what students are thinking, so teachers know what to teach next. At launch, the skill was available for math.